Separating Claude's reasoning from its final answer in an extended thinking response means checking each content block's type. The answer is in `block.text` on blocks of type `"text"`. Reasoning is in `block.thinking`, next to `block.signature`, on blocks of type `"thinking"`; Claude Sonnet 5.5 leaves that text empty under its default display setting, `"omitted"`. Blocks of type `"redacted_thinking"` have `block.data`. In the Anthropic Python SDK, the pattern is a loop over `response.content` that branches on `block.type`:

```python
for block in response.content:
    if block.type == "text":
        print("Answer:", block.text)
    elif block.type == "thinking":
        print("Thinking:", block.thinking, block.signature)
    elif block.type == "redacted_thinking":
        print("Redacted, data length:", len(block.data))
```